**Four mistaken beliefs about the Claude Code Analytics API**

**"Each developer is one row per day."**
The API reports on actors, where an actor is a user or an API key. One actor can have several records for the same day, one for every combination of `terminal_type`, `customer_type`, `subscription_type` and `is_remote` values. A developer who works in `vscode` in the morning and in `tmux` in the afternoon has two different `terminal_type` values and so appears in separate records. Counting records therefore doesn't count people.

**"`starting_at` returns everything from that date onward."**
Metrics are aggregated per day, and a request covers the single day named in `starting_at`. A call with `starting_at=2025-09-08` describes September 8, 2025 and no other date. A month of history means one query for each day of the month.

**"Detailed Claude Code data requires OpenTelemetry."**
The Claude Code Analytics API sits between two other options. It offers more detail than the basic Analytics dashboard in the Claude Console, and it does so without the complexity of the OpenTelemetry integration. A team that has outgrown the dashboard can call `/v1/organizations/usage_report/claude_code` with Admin API credentials.

**"It works wherever we run Claude."**
The Claude Code Analytics API is available on the Claude API. An organization that uses Claude Platform on AWS looks at its Claude Code usage on the **Usage** page in the Claude Console instead.